The dcf-model skill in Anthropic's financial-services repository gives Claude three instructions for the construction phase of a discounted cash flow (DCF) model. Claude builds the Excel model with openpyxl, the Python approach the skill uses for standalone .xlsx files, writing formulas rather than hardcoded values. It follows the xlsx skill conventions for formula construction and formatting. Fill colors are applied only when the user requests them or when specific brand guidelines are provided.